**Shared resources pattern**

Shared resources is a cross-component pattern for Claude Code plugins in which commands, agents and hook scripts draw on common code stored in a `lib/` directory at the plugin root. A bash script loads that code through `${CLAUDE_PLUGIN_ROOT}`, the variable used for portable plugin paths:

```bash
#!/bin/bash
source "${CLAUDE_PLUGIN_ROOT}/lib/test-utils.sh"
run_tests
```

The plugin-structure skill (plugin-dev plugin, anthropics/claude-plugins-official) lists the benefits as code reuse, consistent behavior and easier maintenance.